**What key and permissions for a read-only Claude Tag audit?**

Use an Enterprise Admin API key. The single scope an audit requires is `read:claude_tag`. The Claude Tag API is in beta and only Claude Enterprise organizations can use it.

Put the key in the `ANTHROPIC_API_KEY` environment variable, then create the client. This Python SDK call reads the settings that apply in one Slack channel:

```python
import anthropic

client = anthropic.Anthropic()

channel = client.beta.organization.claude_tag.slack_channels.retrieve(
    "slch_011CZkZmRt4vNq8sHbYw2KdX",
    include_inherited=True,
)
```

That same scope is sufficient for the rest of an audit, such as listing workspaces, channels, Bundles and their targets.